Moving from the default effort to `low` cut one model's cost per attempt from $5.39 USD to $1.05 USD on Anthropic's internal agentic-coding benchmark, while its score went from 93.5% to 88.9%. Effort is a per-request setting that trades cost for intelligence, and here the default on the Messages API is `high`. Both results come from one attempt per repository task, with the model working alone. The model measured was Claude Fable 5.2.